`$message->parsedOutput()` returns a typed instance of your class after a structured outputs request in the Claude PHP SDK. Structured outputs make Claude's response follow a JSON schema. The SDK derives that schema from the PHP 8 property types of the class named in `outputConfig`, and it transforms the schema as well. In this request, `ContactInfo` implements `StructuredOutputModel` and uses `StructuredOutputModelTrait`:

```php
$message = $client->messages->create(
    maxTokens: 1024,
    messages: [['role' => 'user', 'content' => 'Extract: John Smith (john@example.com)']],
    model: 'claude-opus-5-6',
    outputConfig: ['format' => ContactInfo::class],
);

$contact = $message->parsedOutput();
```